Is the tunnel client on your host going through the forward proxy, or connecting to Anthropic directly? For a Claude Enterprise MCP tunnel stack deployed with Docker Compose, a single command answers that. Change to the install's deployment directory and execute the `/tunnel-client` binary inside the `tunnel-client` service, passing its config file. On a running stack, the direct route should stay open until the result passes. The subcommand is `doctor`:

```bash
docker compose exec tunnel-client /tunnel-client doctor --config /etc/tunnel-client/config.yaml
```